Unrelated events appearing between a tool call and its result are expected in one kind of Claude Managed Agents session. They come from other work that the agent does while the tool is still running. The call itself emits the familiar event types found in every other session, and only their order relative to the agent's activity differs. The cause is async tools, the beta feature on select models that lets the agent continue during tool calls.